Some tool calls wait for a person's decision before the agent goes further. In the browser console on a self-hosted Claude Managed Agents server, you recognize such a call by its card, which shows **Approve** and **Deny**. For as long as the call is waiting on you, the badge for the session reads **Idle**.